A plugin marketplace can collect warnings and still pass validation in the Claude Enterprise Plugins API. Passing requires two things: a well-formed `marketplace.json` and no plugin that a synchronization would skip. The report, whose `type` is always `plugin_marketplace_validation_report`, records that verdict in the boolean `valid`. It also counts the plugins declared in `marketplace.json`, falling back to 0 if the file was unreadable, and puts that figure in `total_plugin_count`.